Tomasz has inherited an internal automation tool from a colleague who changed teams. Its dependency list points at the Claude Code SDK packages, while the pages he finds about embedding Claude Code's agent in an application all talk about something with a different name. He was about to rename imports by trial and error until the build passed.

He does not need to guess. Code that uses the Claude Code SDK packages can move to the Claude Agent SDK, and the Agent SDK pages of the Claude Code docs include a Migration guide written for that move. The Agent SDK is a library for Python and TypeScript that runs the Claude Code binary in a process the developer operates, with capabilities such as built-in tools, permissions, sessions and hooks. Tomasz should open the Migration guide and follow it to bring the tool over from the Claude Code SDK packages.